A lawyer about to send a contract summary needs to know whether every escalation has been routed, and an incomplete list of approvers cannot answer that. The escalation reconciliation is written for that lawyer rather than for the business reader. So a Privacy Officer or CISO named by the review stays on the list even though, as often happens, the stakeholder has no idea who holds those roles. Claude follows this rule under `stakeholder-summary`, a skill in Anthropic's commercial-legal plugin (claude-for-legal repository).